Multiple Growth Pathways is one of the guiding principles of the contributor ladder defined in SEP-2148, "MCP Contributor Ladder" (created 2026-01-15), for the Model Context Protocol (MCP) project. It names four kinds of work that all lead to advancement: code, specification work, documentation and community building. Moving up the ladder is therefore not limited to people who write code.